**`GET` and `POST /crm/v3/objects/{type}`**

`GET /crm/v3/objects/{type}` is the HubSpot CRM API call that lists records of one object type. Its params are `limit` (at most 100), `after`, `properties` (comma-separated), `propertiesWithHistory`, `associations` (a comma-separated list of object types) and `archived`. On the same path, `POST` creates a record from a body of `properties` and optional `associations`. Both calls appear in the hubspot-api skill reference of Anthropic's claude-tag-plugins repository.

```
GET  /crm/v3/objects/{type}
POST /crm/v3/objects/{type}    {properties, associations?}
```